**Q: When did Claude Security reach public beta, and for whom?**

Anthropic announced on April 30, 2026, that Claude Security was available in public beta for Enterprise. The beta is open to every Claude Enterprise organization. Claude Security scans codebases for vulnerabilities and drafts targeted patches for the problems it finds, so each finding comes with a proposed fix to review. Before that announcement, the product had been offered as a limited research preview under the name Claude Code Security. Within a Claude Enterprise organization, admins turn it on in the admin console.